If an agent in a self-hosted Claude Managed Agents deployment makes the same tool call again after the database was replaced with a backup, the rerun of an unfinished turn can explain it. Turns left incomplete are run anew, and their tool calls may be issued a second time. This repetition is a known effect of restoring a database backup.